Enterprise Frontier Safeguards (EFS), Anthropic's beta Zero Data Retention offering for eligible organizations using Claude's most capable models, cannot be used without a bucket of your own. That bucket receives your Sealed Safety Data, meaning encrypted prompts, responses, and model reasoning. A workspace that relies on Anthropic-managed storage isn't on EFS. The reason is that Anthropic stores encrypted copies of such a workspace's prompts and responses.